Say your agents run outside the Default Workspace and you hold only an Admin API key. That key won't work for giving a Claude Managed Agents agent its own identity on an MCP server. Switch to a Developer API key, Workload Identity Federation, or CLI sign-in, and make sure you have the Workspace Developer role there. (For the Default Workspace, the matching role is the organization-level `developer`.) These roles grant the right to create vaults and credentials, which workload authorization grants (WAG), a by-request Claude API beta, require.